A finance-minded CTO is weighing automated pull request feedback from Claude and asks whether she can trade depth for speed and a smaller bill, or whether every review is the same size.

Code Review, offered on Team and Enterprise plans for GitHub repositories, handles this with a review level, the setting that determines how thorough each review is. More thorough reviews cost more, and there are three levels. Quick is a lighter pass, and it is both the fastest and the least expensive. Standard balances depth, speed and cost, and it is the default. Deep is the most thorough pass, takes the longest, and costs the most.

If nobody changes anything, her organization gets Standard. To lower the cost and the wait, an Owner or Claude Ship admin selects Quick; to get the closest reading, they select Deep.